Leon records a history show over video calls, and his co-host sometimes joins late. He wants to be centered while alone and have the screen switch to two side-by-side hosts once she arrives.

The Zoom plugin in Anthropic's `knowledge-work-plugins` repository has an example for this, the `PodcastLayout` class, built on the Zoom Apps SDK's immersive mode for custom video layouts. Its `start()` method begins immersive mode, draws a gradient canvas background and lays out participants. One participant is centered at `x: 340`. With two or more, the first two are placed at `x: 40` and `x: 660`. A listener handles late arrivals by re-fetching the list and redrawing:

```javascript
zoomSdk.addEventListener('onParticipantChange', async () => {
  const { participants } = await zoomSdk.getMeetingParticipants();
  await this.layoutParticipants(participants);
});
```

When the recording is over, `stop()` calls `closeRenderingContext()` to exit immersive mode.